**OpenShell 0.1.2, docker driver. The supervisor gets the policy advisor guide into the sandbox on its own, right?**

Not under that driver. NVIDIA OpenShell's supervisor does install the two policy advisor guide files itself, at `/etc/openshell/skills/`. With the OpenShell 0.1.2 docker driver, though, the workload runs as a non-root user with no capabilities and cannot be written to, so the files never arrive. This is how Anthropic's claude-quickstarts repository describes the problem in its `managed-agents/self-hosted-sandboxes/openshell-policy` quickstart, which refers to `ISSUES.md` for it. The statement is specifically about release 0.1.2 and its docker driver. That quickstart works around the gap by having its sandbox image copy the files into place.